**I had a useful chat with Claude about handling my one-on-ones, using Cloverleaf's insights. Is there a way to keep getting coached on that topic instead of leaving it as a one-off?**

There is. One of the key features of the Cloverleaf integration for Claude is starting an ongoing Cloverleaf coaching plan on a topic taken from your conversation. Cloverleaf says that it takes one click. In your case, the subject of one-on-ones that came up in the chat could become the topic of the plan. The integration's list of tools includes one named `startCoachingPlan`. You need a connected Cloverleaf account with completed assessments to use the integration.